**Q: Can you give me a concrete picture of how an email agent might look things up in other apps?**

Anthropic's September 2025 article "Building agents with the Claude Agent SDK" sketches an illustrative email agent that uses Model Context Protocol (MCP) servers, which supply standardized integrations to external services. The agent might search Slack messages to understand team context. It might also check Asana tasks to see whether someone has already been assigned to handle a customer request.

To do so it calls tools like `search_slack_messages` or `get_asana_tasks`, the article's example names, and the MCP handles the rest. Anthropic adds that the growing MCP ecosystem lets developers add capabilities quickly as pre-built integrations become available, which leaves them free to focus on agent behavior.